A low consult rate with the Claude advisor tool (beta) means the executor model seldom asks its advisor for help. One fix is a system prompt that asks for consultations, followed by a new measurement; Anthropic's suggested prompt made no clear difference for Claude Sonnet 5.5 on 20 SWE-bench Pro problems. The other is restoring the executor's effort if the rate collapses. On earlier models, one pairing consulted on most SWE-bench Pro tasks at default effort, on few at lowered effort, and then scored below the executor alone at its default effort.